To confirm that a patch really closes an exploit path, a frontier model can test it directly, Anthropic says, provided the vulnerability report is clear and thorough, maybe even with a proof-of-concept. Anthropic adds that such models are getting better at producing patches to accompany reports, and that they can automate the acceptance of upstream patches by checking that neither tests nor internal systems break after the upgrade. Anthropic labels this group of practices "AI upgrade automation" in "Preparing your security program for AI-accelerated offense."